`approve` has two legitimate designs in a Rust program that streams Claude Managed Agents (beta) events. One asks a person whether the call may proceed. The other applies a rule of the developer's own to the tool's name and input. The Anthropic Rust SDK does not provide the function; the event loop calls the developer's version for a paused call and passes the result to `confirm`, a closure that sends the decision. `Event` and `Permission` below are aliases for `BetaManagedAgentsStreamSessionEvents` and `BetaManagedAgentsAgentEvaluatedPermission`.

```rust
Event::AgentToolUse(call) if call.evaluated_permission == Some(Permission::Ask) => {
    confirm(&call.id, approve(&call.name, &call.input)).await?;
}
```

It should deny on unwatched runs and never allow every paused call.